**Packaging and iterating compared: Steps 5 and 6 of the skill-creator guide**

The skill-creator guide (`references/skill-creator-original.md` in the skill-development skill of the plugin-dev plugin, anthropics/claude-plugins-official) lays out a process for building skills, which are self-contained packages made of a SKILL.md file and optional bundled scripts, references and assets. Step 5 is "Packaging a Skill" and Step 6 is "Iterate". Both examine the skill's quality, but they begin at different moments and rely on different evidence.

| | Step 5: Packaging a Skill | Step 6: Iterate |
|---|---|---|
| Starting point | The skill is ready. | The skill has been tested, and users may request improvements. |
| Aim | A distributable zip file is shared with the user. | SKILL.md or the bundled resources are improved. |
| How problems surface | `package_skill.py` validates the skill automatically. | Struggles or inefficiencies are noticed during real use. |

The checking in Step 5 is done by the script before any packaging happens. It inspects the format and required fields of the YAML frontmatter (the metadata block at the top of SKILL.md), the naming conventions and directory structure, the completeness and quality of the description, and the organization of files along with resource references.

Step 6 depends on experience with the skill. The guide observes that improvement requests often arrive right after someone has used it, when the context of how it performed is fresh. Its workflow runs in four stages: put the skill to work on real tasks, watch for struggles or inefficiencies, work out what in SKILL.md or the bundled resources needs updating, and finally make those changes and test once more.